**How does my code know whether a custom tool call from a Claude Managed Agents agent is actually permitted?**

The event that requests the call carries the answer. Custom tools are the ones your application runs, and the agent asks for one by emitting `agent.custom_tool_use`. That event includes `evaluated_permission`, which tells you whether the call is allowed.

Read `evaluated_permission` first, before any other handling. The arrival of the event alone does not mean the tool may run. When the call is allowed, execute the tool and return its output in a `user.custom_tool_result` event. For a custom tool that creates a support ticket, for instance, the ticket gets created only after that check shows the call is allowed.